**I set `ANTHROPIC_BEDROCK_REGION`, but I suspect my `ant` CLI calls to Claude aren't reaching Amazon Bedrock at all. What could be overriding it?**

Several settings outrank the Bedrock region in `ant`, and any of them can route the request elsewhere. Look for these and leave them unset:

- `ANTHROPIC_API_KEY` and `ANTHROPIC_AUTH_TOKEN`
- an `ant` profile selected with `--profile` or `ANTHROPIC_PROFILE`
- Workload Identity Federation variables
- settings for other cloud platforms

They take precedence whether you supply the region through `ANTHROPIC_BEDROCK_REGION` or the `--bedrock-region` flag. Also confirm that you have the latest version of `ant`, which is the one that sends requests to `bedrock-runtime` based on that region. After cleaning up, run `ant auth status` with the same region setting and check that the `Bedrock` row shows `(active)`.